**Q: Someone told me pypdfium2 is built on the PDF engine from Chromium and can stand in for PyMuPDF. Is that right?**

Yes on both counts. pypdfium2 is a Python binding for PDFium, which is Chromium's PDF library, and it is offered under an Apache/BSD license. The advanced reference for the PDF skill in Anthropic's anthropics/skills repository (`skills/pdf/REFERENCE.md`) says that it "serves as a PyMuPDF replacement" and calls it excellent for fast PDF rendering and image generation. The examples there import it under a short alias:

```python
import pypdfium2 as pdfium
```

They then use it to turn pages into PNG and JPEG images and to extract page text.